**Q: Our handler finds the first `tool_use` block in a Claude API response, runs it and replies. It has passed every test so far. Is it correct?**

It has a gap. Parallel tool use is on by default in the Claude Messages API, so one response can contain several `tool_use` blocks, each a separate request to run a tool. Every one of them needs its own `tool_result` in the next `user` message. Loop over the whole response instead, as in this Python SDK snippet, where `run_tool` is your own function:

```python
tool_results = [
    {
        "type": "tool_result",
        "tool_use_id": block.id,
        "content": run_tool(block.name, block.input),
    }
    for block in response.content
    if block.type == "tool_use"
]
```

Send `tool_results` as the content of that single `user` message, after the unchanged assistant turn.